Creating and deleting Qlik Cloud objects from Claude is done with paired tools. A bookmark is covered by `qlik_create_bookmark` and `qlik_delete_bookmark`, and an automation by `qlik_create_automation` and `qlik_delete_automation`. The pattern continues with `qlik_create_data_product` and `qlik_delete_data_product`, `qlik_create_measure` and `qlik_delete_measure`, and `qlik_create_dimension` and `qlik_delete_dimension`. A further create tool is `qlik_create_data_object`. These names appear among the Qlik MCP tools on the Qlik listing in the Claude Marketplace.